# Design note: running Claude Code in containers from a TypeScript Agent SDK host

**Goal.** A Node service uses the Claude Agent SDK for TypeScript to start Claude Code inside containers, and any worker host should be able to continue a session that another one began.

**Process launch.** We set `spawnClaudeCodeProcess` to our own function, with the signature `(options: SpawnOptions) => SpawnedProcess`. This option exists for running Claude Code in VMs, containers, or remote environments.

**Diagnostics.** A `stderr` callback of type `(data: string) => void` receives stderr output, which we forward to the service log.

**Sandbox and settings transport.** Sandbox behavior is set in code through the `sandbox` option. How `sandbox` and inline `settings` reach Claude Code is decided by `settingsDelivery`, available from Agent SDK v0.3.345. Its default, `'argv'`, uses a command-line argument. We chose `'initialize'`, which sends them over stdin and additionally requires Claude Code v2.1.327 or later.

**Shell commands.** Our MCP server offers a tool named `mcp__workspace__bash`. The `toolAliases` option maps a built-in tool name to an MCP tool name, so Claude calls our implementation in place of the built-in `Bash`.

**Handoff between hosts.** Passing `sessionStore` mirrors transcripts to an external backend, where another host can resume them. We leave the alpha `sessionStoreFlush` option at its default, `'batched'`. The alternative is `'eager'`, and neither value has any effect unless `sessionStore` is set.

```typescript
import { query } from "@anthropic-ai/claude-agent-sdk";
// Our own spawn function, store, sandbox settings and MCP server configs
import { spawnInContainer, store, sandboxSettings, servers } from "./infra";

const result = query({
  prompt: "Build the project",
  options: {
    spawnClaudeCodeProcess: spawnInContainer,
    stderr: (data) => console.error(data),
    sandbox: sandboxSettings,
    settingsDelivery: "initialize",
    mcpServers: servers,
    toolAliases: { Bash: "mcp__workspace__bash" },
    sessionStore: store,
  },
});
```